**Example intent.md**

The example `intent.md` proto-spec in Anthropic's AI-native SDLC playbook has a title, a line with author and status, and five headed parts: Problem, Proposed outcome, Affected users and systems, Constraints, and Open questions.

```markdown
# Intent: claims status self-service
Author: J. Ortiz (claims operations). Status: draft.
## Problem
Customers phone the contact center to ask where their claim is.
Handlers spend roughly a third of call time on status-only queries.
## Proposed outcome
Customers see claim status, next step and expected date in the portal.
## Affected users and systems
Claims handlers, portal team, claims-core API.
## Constraints
No new PII in the portal session. Existing authentication only.
## Open questions
Do third-party loss adjusters need access too?
```